`name`, `access_type` and `external_user_details` are arguments of `client.user_profiles.create`, the Python SDK call that registers an end customer as a user profile on the Claude API. `name` holds something like the customer company's name. `access_type` is `"passthrough"` for a customer that buys API access from you; omit it, and the default `application` applies, for a customer that uses your product. `external_user_details` is a dictionary that can carry a `reference_id`.

```python
profile = client.user_profiles.create(
    name="Example Corp",
    access_type="passthrough",
    external_user_details={"reference_id": "cust-123"},
)
```